Response font is the Claude app setting that determines whether Claude's responses appear in the same font as the interface. It has two options. Match interface uses the font chosen under Interface font, and Anthropic Serif is the alternative. The setting is in Settings > Appearance, or Settings > General in the older Settings layout. In the refreshed look on Claude for iOS, the options differ: "Anthropic Sans" or "Anthropic Serif."